**Q: I'm brand new to the Firetiger plugin for Claude Code and honestly not sure where to begin. Do I have to wire up each piece by hand, or is there some kind of onboarding?**

There is a guided onboarding flow, and you start it with one command in Claude Code:

```
/firetiger:setup
```

That command does four jobs in a single flow. It auto-detects your stack, with Vercel, AWS, GCP and Cloudflare being the platforms that the plugin's listing names. It connects integrations, instruments your code with OpenTelemetry, and creates a monitoring agent. You therefore don't need to run a separate step for each of those pieces to get a project onboarded to Firetiger.